**Q: I'm about to send my first pull request to Anthropic's claude-tag-plugins repo on GitHub. If it gets merged, I'm on the hook for helping people who run into problems with my code, aren't I?**

No. Section 6 (Support and Warranties) of the project's Individual Contributor License Agreement v2.2, kept in `CLA.md`, says contributors are not expected to provide support for their Contributions, except to the extent they want to. A Contribution is original work you intentionally submit to Anthropic, PBC for inclusion in, or documentation of, products it owns or manages. The agreement names three options: "You may provide support for free, for a fee, or not at all." Helping at no cost, charging for help and declining to help are all permitted.